**Standard Team seat. Do I get a Fable reset, or just the included week?**

You can get both. In the Claude Fable 5.2 launch offer, standard seats on Team plans and Pro plans receive one Fable limit reset along with the week of included Fable models. The reset gives back the weekly usage you spent on Fable models and refills your five-hour limit if your account has one.

A cutoff applies: paid billing had to be in place before November 9, 2026 at 10:00 am PT. For a Team seat, that means the organization's billing, and you must also have joined the organization before that time. The reset expires on November 16, 2026 at 11:59 pm PT, when the included week ends.